**Q: New to this. How can I tell whether the MCP server I just configured for Claude Desktop on 3P really works?**

Check it at two points. First, in the in-app configuration window, click **Test this connection** on the managed MCP server (the connector you're deploying to users' devices). You'll see either the tools the server offers or the error it returns. Second, once you have saved or deployed the configuration, open Claude Desktop and confirm that the server connects there. A remote server that still needs a sign-in may never have connected; look for it on the **Plugins** page under **From your organization**, or else under **Plugins > Your plugins > Show all**.